Choosing among the "Link your Claude" labels depends on what the click starts. If it begins the approval for Linked billing, the final word is "organization", giving "Link your Claude organization" on the Linked billing button. If it begins signing in with Claude, the final word is "account" or "identity", giving "Link your Claude account" or "Link your Claude identity" on the sign-in button. These wordings apply to Claude Platform OAuth during its beta, when behavior may still change.